**Fields of a PDF citation in the Claude API**

A citation is the record that the Claude API returns to link one of Claude's claims to a passage in a document you supplied. When citations are enabled and the document is a PDF, each citation contains these fields:

- `cited_text`: the exact supporting text
- `document_index`: which document is referenced
- `document_title`: the title you assigned
- `start_page_number`: where the cited text begins
- `end_page_number`: where the cited text ends

Plain text sources report character positions in place of page numbers.